The Tactician review is the plain-verdict review that the What If the Tactician Built This plugin gives when a user asks to have the Tactician take a look. The plugin's Claude marketplace listing, credited to Lex from SigmaStudioz, says the review orders reversible steps first and has the risky step rehearsed. It also says the review changes the loop when a party will not move, and sets out the exact execution along with the point where a specialist takes over.